A software founder wants a three-part clip of a person talking to the camera about her app, and it should look like something a real person filmed. She says nothing about shots or angles.

Rule 10 of the QuickDesign CLI skill tells Claude to leave the camera where it is unless the user explicitly asks for a change. Documentary-style UGC, meaning creator-style footage such as a street interview, kitchen demo, founder POV, customer testimonial or vlog, reads as one continuous camera point. The default is the same framing (for example, a mid-shot at eye level), the same distance, and the avatar, the on-screen person, in roughly the same position in every segment. Between segments, only the avatar's hand position, gaze or expression changes. The transition comes from a gesture, a line or a micro-expression, with no angle cut.